**Ring 2 and Ring 3 of Anthropic's tool-using agent tutorial compared**

Ring 2 and Ring 3 are two standalone Python programs for the Claude API that differ in how they treat tool calls. Ring 2 is the agentic loop (tools run repeatedly until Claude stops requesting them) with the single tool `create_calendar_event`. It handles one `tool_use` block per response and sends this on each request:

```python
tool_choice={"type": "auto", "disable_parallel_tool_use": True}
```

Ring 3 has two tools and supports parallel calls. Its requests omit `tool_choice`, and its loop handles all `tool_use` blocks in the response.